A colleague's snippet for a real-estate listing writer uses a class called `GoogleCredentials`, but the import lines were cut off when it was pasted into chat. The Java developer who received it searches under `com.anthropic.client` and `com.anthropic.core`, finds nothing, and suspects a broken install.

The search was aimed at the wrong packages. In Java code that uses the Anthropic Java SDK, `GoogleCredentials` is imported from the package `com.google.auth.oauth2`:

```java
import com.google.auth.oauth2.GoogleCredentials;
```

The SDK's own client types keep their `com.anthropic` imports, such as `com.anthropic.client.AnthropicClient`.

If the listing writer reaches Claude through a cloud platform, its build also needs the matching artifact beside `anthropic-java`, at the same version. Examples are `anthropic-java-vertex` and `anthropic-java-google-cloud`, which is in beta and is for Claude Models on Google Cloud (Anthropic managed).